An application that leaves its model setting alone is never moved automatically to the latest or best-performing Claude version, provided the setting holds a model ID from the Claude 4.6 generation or later. Expecting that kind of evergreen routing is a common mistake. In these generations the ID carries no date, yet it is the release's canonical ID and maps to one unchanging snapshot. Sending `claude-sonnet-4-6` to the Claude API therefore always reaches the same Claude Sonnet 4.6 snapshot.